After an import into Claude Desktop for Claude for Government, a project can have a folder on it that Claude is still unable to read. The import placed the folder there, and it stays unreadable until you add it to the project yourself a second time. Re-adding the folder is the step that makes an imported project folder readable, and the limit applies when you work in Chat.